**Stopping `.mcpb` and `.dxt` plugin servers from starting**

Plugins can bundle MCP servers as `.mcpb` or `.dxt` files. An organization using Claude Desktop on 3P can keep Code sessions from starting those bundled servers, provided the device runs Claude Desktop 20.10192.0 or later. Two configuration keys lead to that outcome, and only one of them is needed: the administrator sets `isDesktopExtensionSignatureRequired` to `true`, or sets `isDesktopExtensionEnabled` to `false`.